An observability engineer at a streaming service builds a dashboard to split cache writes by lifetime for the desktop app's traffic. Both the short-lived and the hour-long series sit flat at zero, although colleagues use the app all day.

The gap lies in what the LLM gateway, the proxy between the app and the provider, sends back. For Claude Desktop on 3P (third-party), the gateway should return the provider's `cache_creation` object inside `usage`, with its `ephemeral_5m_input_tokens` and `ephemeral_1h_input_tokens` fields. Without that object, the API request event in the OpenTelemetry export reports `0` for both `cache_creation_5m_tokens` and `cache_creation_1h_tokens`. The engineer asks the gateway's owner to pass `cache_creation` through with both fields. Returning the provider's whole `usage` object unchanged on every response covers this along with the other usage fields.